Agent Battle, Anthropic's Claude Managed Agents workshop in which Claude plays Minecraft, carries a disclaimer at the top of its README. The workshop is described there as "Not an official Minecraft event." The notice adds that Anthropic is not affiliated with, endorsed by, or sponsored by Microsoft / Mojang, and that the Minecraft trademarks, characters and game are the property of Microsoft / Mojang.